**Canva job came back `JOB_FAILED` in canva-creator. Where do I look?**

Look at `job.error.message`. According to the Canva Connect API reference in the canva-creator skill of Anthropic's small-business plugin, `JOB_FAILED` means an asynchronous job failed, and checking that message is the prescribed step. Asynchronous jobs are the ones that return a job ID and are polled until `status == "success"`, such as autofills, asset uploads and exports.

The reference names an oversized asset as a common cause. For asset uploads it lists a maximum file size of 100 MB, so a large product photo is worth checking once you have read the error message.